A Claude Code cloud scheduled task, which is a saved prompt with repositories and connectors that runs automatically, accepts one or more triggers and can combine them. The types are Schedule, API, and GitHub. As an example, a single PR review task can run nightly, be triggered from a deploy script, and also react to new pull requests. Cloud scheduled tasks in Claude Code are in research preview.